**The retry in Multi Round-Trip Requests**

In the Multi Round-Trip Requests (MRTR) flow of the Model Context Protocol (MCP) 2026-07-28 specification, the retry is a new request. It repeats the params of the original request and adds the input that the server asked for. The specification's example numbers the messages like this:

```text
client -> server: client request (id: 1, request params)
server -> client: request for additional input
client -> server: client request (id: 2, request params, requested input)
server -> client: Result (id: 2, result)
```

The final result is returned on id 2, the id of the retry.